Once a cancel-by deadline has passed without a recorded cancellation, a team has three courses open: ask the counterparty for a late cancellation ("rarely works but worth asking", in the skill's words), take the renewal and mark next year's cancel-by date right away, or look through the agreement for another way out, whether termination for convenience or for cause. These options follow the table of missed windows in "the bad news report", which is Mode 4 of the renewal-tracker skill from the commercial-legal plugin in Anthropic's claude-for-legal repository.